One block anywhere in the calling chain is enough to keep a site out of a subagent's reach. If the coordinator agent blocks `forum.example` and its researcher blocks `ads.example`, the researcher can reach neither. Permissions combine the opposite way: with the coordinator allowing `docs.example` and `wiki.example` and the researcher allowing `wiki.example` and `news.example`, only `wiki.example` remains. In Claude Managed Agents multiagent sessions (beta), this is the union of `blocked_domains` and the intersection of `allowed_domains` for `web_search` and `web_fetch`.